**Can a pod match a federation rule without an Anthropic-specific token volume?**

Yes, if the rule is missing one matcher. All pods in a Kubernetes cluster come with a projected token for the cluster's default audience, whether or not anyone added a volume with `audience: https://api.anthropic.com`. A Workload Identity Federation rule for the Claude API that places no condition on the token's audience matches those default tokens as well. The matcher whose absence causes this is `audience`, part of the rule's `match` block.